The Community Impact Guidelines are the part of the anthropics/claude-tag-plugins Code of Conduct that community leaders follow when determining consequences for any action they deem a violation. There are four numbered levels:

1. Correction
2. Warning
3. Temporary Ban
4. Permanent Ban

Each level is described in two parts, a "Community Impact" that states the kind of behavior covered and a "Consequence" that states the response.